# Code review: a Docker Compose MCP tunnel stack

This review covers a first deployment of an MCP tunnel on Claude Platform (research preview). The stack has a cloudflared service, which connects out to the tunnel edge, and an `mcp-proxy` service, which forwards traffic to an upstream MCP server. The author reported three failures.

**Comment 1: `routes` has the wrong YAML type.** The submitted proxy config contained this:

```yaml
routes:
  - mcp: http://your-mcp-server:8080
```

The leading dash makes `routes` a list, and the proxy exits with `cannot unmarshal !!seq into map[string]string`. The proxy expects a map from names to URLs, in the shape `routes: { name: http://host:port }`. Drop the dash:

```yaml
routes:
  mcp: http://your-mcp-server:8080
```

**Comment 2: the proxy cannot read its TLS key.** The file `data/tls.key` has mode `0600`. Because the proxy container runs as a non-root user, it stops with `open /data/tls.key: permission denied`. Loosen the mode:

```bash
chmod 644 data/tls.key
```

**Comment 3: cloudflared has nowhere to send traffic.** Callers received HTTP 500, and the cloudflared log contained `No ingress rules were defined`. That pairing means cloudflared lacks a local target. The cloudflared service needs two additions: the argument `--url http://localhost:8080` and the setting `network_mode: "service:mcp-proxy"`. Please add both.

**Comment 4: restart after config edits.** The author plans further changes to `config.yaml`. An edit with no restart can leave the proxy logging `no route for host`, and the same line appears when `tunnel_domain` is not the assigned domain. Compare `tunnel_domain` character by character with the domain on the tunnel detail page, and run `docker compose restart mcp-proxy` once the file is saved.